Two keys with the same name confuse a developer setting up Claude's workspace for a music-school practice tracker. Assuming one was a duplicate, he flattened the settings into a single-level PHP array.

Both belong there, at different depths. For a Claude Managed Agents environment, the `config` array passed to `$client->beta->environments->create` in the Anthropic PHP SDK is nested:

```php
$environment = $client->beta->environments->create(
    name: 'practice-tracker-env',
    config: [
        'type' => 'cloud',
        'networking' => [
            'type' => 'limited',
            'allow_package_managers' => true,
            'allow_mcp_servers' => true,
        ],
    ],
);
```

The top-level `'type' => 'cloud'` sets the environment type. The inner `'type'`, here `'limited'`, belongs to `'networking'`, and the booleans `'allow_package_managers'` and `'allow_mcp_servers'` sit beside it in that nested array. The keys use snake_case exactly as shown. Creating the environment in code suits programmatic provisioning; otherwise, version-controlled files synced with `ant apply` are recommended.